Launch day for a grant-writing assistant is scheduled to the hour: get access to Anthropic's safeguards program in the morning, then create the customer workspace with a university client's own encryption key before lunch. The developer can't find anywhere in the Claude Console to add that key.

The schedule needs slack. Customer-managed keys are optional when offering Enterprise Frontier Safeguards (EFS) on Claude Platform, and access to them can take a day longer than access to EFS itself.

To use the company's key or a customer's key, the developer opens the Data retention page (platform.claude.com/data-controls/retention), selects **Organization**, and waits for **Encryption keys** to appear. Registering the key and creating the workspace both wait until then. If **Encryption keys** is still missing after a day, the next move is to ask the account team or contact support.